A mobile puzzle-app team assumes that locking manual settings freezes which code Claude can reach from Slack. Their lead developer wants to know whether that assumption holds before relying on it.

It holds only partly. Claude Tag Bundles are what give Claude access to things such as repositories. Claude Tag read-only mode, the organization setting that limits manual Claude Tag changes in claude.ai and Slack, refuses a person's attempt to attach or detach a Bundle. It allows some other Bundle changes, including editing what a Bundle holds. People can therefore still widen Claude's access while the mode is on.

The team can turn the mode on through an organization owner and add a check: the scripts that call the Claude Tag API compare each Bundle's repositories, plugins, credentials, and domains with what they set, which catches some such changes. The API is in beta for Claude Enterprise organizations only.